Two export jobs at a video game studio copy session transcripts from Anthropic's Compliance API. One handles sessions that ran on employees' machines, and the other handles sessions that ran in the cloud. They use the same pacing code, yet the cloud job hits 429 responses while the shared allowance still has room.

The two endpoint families are limited differently. Local sessions run on users' machines, and the local session endpoints count only against the shared limit: 600 requests per minute for each parent organization, across all keys and `/v1/compliance/*` endpoints. Remote sessions run in the cloud, and the remote session endpoints carry a second request budget on top of the shared limit, also keyed to the parent organization.

Staying under 600 therefore doesn't rule out a 429 for the cloud job. It needs its own handling for the second budget: honor `retry-after`, and back off exponentially if the 429 repeats.